As one of the tool types in Claude Managed Agents, `mcp_toolset` makes the capabilities of connected MCP servers available to an agent. Access is granted per server through the toolset, so each MCP server is a separate grant. Calls to these MCP tools are run by Anthropic's orchestration layer, which sets them apart from custom tools, where the developer's application does the work and returns results.